# Missing Engagement Context and Throwing Campaign Methods in Zoom Contact Center Apps

The GitHub repository anthropics/knowledge-work-plugins contains a partner-built Claude plugin for Zoom, meant for planning, building and debugging Zoom integrations. Its Contact Center skill carries a troubleshooting guide titled "Common Drift and Breaks". The guide is organized by symptom, and each entry pairs likely causes with a numbered list of checks. Five symptoms are covered: engagement context that is missing, Campaign SDK methods that throw, a native service that does not respond, a rejoin flow that fails, and behavior that changed after a release.

The first entry deals with an app that has no engagement context. The guide names three likely causes. The app may not be running in Contact Center context at all. The SDK capabilities it needs may be absent from `config`. Or the identity/context token path may be incomplete. The checks begin with the broadest question: confirm the running context first, then confirm that the capabilities include the engagement APIs and events, and finally confirm the app manifest and feature toggles.

The second entry covers Campaign SDK methods that raise errors when called. Here too the guide offers three likely explanations. One is timing, where the methods are invoked before the `zoomCampaignSdk:ready` event. Another is setup, in the form of an invalid API key or missing campaign configuration. The third is blocking, where the script is stopped by CSP (Content Security Policy), by ad-blockers or along the tag-manager path.

The guide labels these causes as likely, so they are candidates that the numbered checks confirm or rule out.